**Edge case: a logged-in user adds Sign in with Claude, but that `sub` already sits on a different account of ours. Move it over?**

Show an error instead. The `sub` claim in the ID token identifies a person to your OAuth app. When a logged-in user adds Sign in with Claude (beta) as a way to log in, you skip the usual email lookup and store the `sub` on that account, unless another account already has it.

Cleanup is the same after either outcome. Once you have linked the account or shown an error, delete the values that you stored on your server when the flow began: the session's account ID, `state`, `nonce` and the code verifier. Deleting them means nobody can reuse them.